How a change was checked gets recorded in a pull request to the anthropics/claude-quickstarts GitHub repository through a written description and three checkboxes. The prompt for the description reads "Describe the testing you've done". The boxes are labeled "Added/updated unit tests", "Tested manually" and "Verified in development environment". Both the prompt and the boxes belong to the section headed Testing in `.github/pull_request_template.md`.